An `estimated_tokens` field joins the Claude API's `thinking_delta` events, the stream events that belong to thinking blocks, when a request opts in to the estimated token count. The feature is in beta, and the opt-in is the `thinking-token-count-2026-05-13` beta header. Apps use the field to show how much thinking Claude has done so far. Claude Opus 5.6 and Claude Sonnet 5.6 provide it with any `display` value, and other models provide it with any value except `"summarized"`.